# Support desk: three tickets about the wait tool in Claude async tools

These sample tickets concern async tools on the Claude Messages API. With this feature, on Claude Opus 4.8 and newer models, an application answers a slow custom tool call with a running result (a `tool_result` with `status: "running"`) and sends a late result when the work is done. Claude waits by calling the wait tool.

**Ticket 1: "Our wrapper adds `defer_loading` to every tool, and requests to `claude-haiku-5-5` now return 400."**

The wait tool is the likely cause. It accepts `cache_control`, optionally, like any tool, and none of the other optional tool properties. `defer_loading`, `strict`, `allowed_callers` and `eager_input_streaming` all lead to a 400 error. Exempt the entry from the wrapper. A valid one with a 10-minute limit per wait looks like this:

```json
{ "type": "wait_20261101", "name": "wait", "max_wait_seconds": 600 }
```

Keep `type` and `name` exactly as shown. Only `max_wait_seconds` is yours to set or leave out.

**Ticket 2: "We already define a custom tool called `wait` for browser delays. Does that cover the requirement?"**

It doesn't. A custom tool with that name isn't the wait tool, and `tools` can't hold both of them. Rename yours, for example to `pause_browser`, and then declare `wait_20261101`.

**Ticket 3: "We reload saved conversations for follow-up questions. All jobs finished yesterday. Can we drop the wait tool?"**

Not for those conversations. Their `messages` still include running results and late results, and any request whose `messages` contain either kind must have an entry for the wait tool. The rule keeps applying after the last call has ended.